**Writing for two readers: prompt guidance for agents that use the advisor tool**

When you add the advisor tool (beta, header `advisor-tool-2026-03-01`) to a Claude Messages API request, your system prompt gains a second reader. The executor model does the work, and a higher-intelligence advisor model is consulted for strategic guidance.

The handoff works like this. The executor emits a `server_tool_use` block with `name: "advisor"`. Anthropic then runs the advisor server-side as a separate inference pass over the executor's transcript. The guidance returns as an `advisor_tool_result` block, and the executor continues, informed by it.

**Put constraints where the advisor reads.** The transcript holds your system prompt, the tool definitions, earlier turns, tool results and the executor's text so far in this turn. A rule such as "never edit generated files" is visible to the advisor when it sits in the system prompt.

**Remember that your prompt is quoted material.** The advisor operates under its own system prompt, supplied by Anthropic. Yours arrives as part of the context it reads.

**Don't expect the advisor to investigate.** It can read a tool's definition, but it runs without tools and without context management. It works from what the transcript already contains, including the tool results gathered so far.

**Keep plans in text.** You can't rely on the executor's thinking blocks reaching the advisor, so a plan written only there might be missed. If you want a plan reviewed, ask the executor to state it in ordinary text.

**Expect advice text only.** The advisor's thinking is not passed back to the executor.